"At least one tool must have defer_loading=false. All tools cannot be deferred." is the message of a 400 `invalid_request_error` from the Claude API. It appears when a request sets `defer_loading: true` (load only after discovery by search) on every tool, the tool search tool included. Removing `defer_loading` from the tool search tool fixes it. For the regex variant, the entry then reads:

```json
{
  "type": "tool_search_tool_regex_20251119",
  "name": "tool_search_tool_regex"
}
```